Users of Tom's desktop assistant report a crash whenever they paste a huge block of text into one particular field. The assistant is a Model Context Protocol (MCP) client using the Streamable HTTP transport, and that field's value is mirrored into an HTTP header. Logs show an HTTP status that his code never anticipated.

SEP-2243, the MCP header proposal created 2026-02-04, addresses this case. Clients SHOULD gracefully handle two responses: `413 Request Entity Too Large` and `431 Request Header Fields Too Large`. These are the standard HTTP status codes with which servers and intermediaries reject oversized headers. The proposal defines no header size limit, and each deployment may set its own, so no fixed protocol number tells Tom in advance what will pass.

He adds handling for both codes, for instance showing a message that the input is too large. The current MCP specification has the authoritative requirements.